**Getting a repository plugin's MCP server to load**

To make an MCP server usable from a plugin that is committed to a repository, keep its declaration inline or place it in a `.mcp.json` within the plugin's own directory. Two other ways of declaring it cause Claude Code to skip the server for a project-scope plugin. One is pointing to a file outside the plugin directory. The other is packaging the server as a `.mcpb` or `.dxt` file, the format known as an MCP bundle.